Before a holiday sales push, a developer at a cosmetics subscription brand hesitates over a switch in claude.ai. Her Terraform runs adjust Claude's Slack settings every week, and the switch's name suggests those runs would start failing.

The switch is **API / Terraform read-only mode**, which turns on Claude Tag read-only mode. Its label points the wrong way. The mode restricts people making manual Claude Tag changes in claude.ai and Slack; it places no limit on the Claude Tag API or on Terraform. Every Claude Tag API endpoint returns the same response whether the mode is on or off, so her Terraform configuration keeps working without edits.

She can ask an organization owner to turn it on, on the **Advanced** tab of Claude Tag's **Slack** page. The Claude Tag API is in beta and is open to Claude Enterprise organizations only.